**Q: So I've been playing with the computer tools in the Claude Messages API, and I keep wondering: is there any action that just tells you where the mouse pointer is sitting right now?**

There is. The computer toolset includes an action named `cursor_position`, which gets the current (x, y) pixel coordinate of the cursor. Its input type is `ComputerCursorPositionInput`. A call to it appears as a `tool_use` block with `name: "cursor_position"` and `toolset_name: "computer"`. The action also has its own type for config overrides, `ComputerCursorPositionConfig`.